**Q: Nightly job idea: dump all my agents to a file with the `ant` CLI, one record per row, then search it later. What's the least fiddly way?**

Ask the list command for JSON Lines with `--format jsonl`. The `ant` CLI for the Claude API then writes each item as a single line of JSON, and list endpoints auto-paginate, so you write no page-fetching code of your own.

```bash
ant beta:agents list --format jsonl > agents.jsonl
grep "Coding Assistant" agents.jsonl
head -n 10 agents.jsonl
```

Since one line equals one item, `grep` hands back the complete matching agent and `head` hands back ten complete agents. Indented JSON spreads an item over many lines, which is why `jsonl` is the format for parsing list output in scripts. Agents are a beta resource, hence the `beta:` prefix.